**A short model ID matched a global one**

Lukas administers Claude Desktop on third-party (3P) for a design agency on Amazon Bedrock. He wants new sessions to start in the EU geography. He set the starting model to `claude-sonnet-5` and wonders whether that pins the geography.

It doesn't. In the `defaultModel` key, which names the model that new sessions start on in Claude Desktop 20.24353.0 or later, a Claude model ID such as `claude-sonnet-5` also matches the provider's ID for that model with a date or a prefix. That includes `global.`, and on Amazon Bedrock a `global.` ID lets AWS process requests in any Region. To start sessions in one geography, Lukas enters the provider's full ID:

```json
{
  "defaultModel": "eu.anthropic.claude-sonnet-5"
}
```

He keeps `inferenceModels` unset, because Claude Desktop ignores `defaultModel` when that list is set.